# Building a handbook Q&A agent that delegates only its reading

A company wants a Claude Managed Agents agent (beta) that answers one handbook question per message. Some questions touch several long manuals, so the agent should split the reading among copies of itself.

**Choosing the shape.** A one-question-at-a-time agent with no fan-out would need neither a roster (a list of agents to delegate to) nor dynamic workflows (background runs of many agents in phases). This one delegates a question's reading to its own copies, which is the case for a roster with workflows disabled. Had the company asked for a team of helpers or specialists, workflows would be on.

**Writing the block in Python (SDK 1.13.0 or later).** Here `roster` holds your roster entries and `advisor_model` holds the advisor's model.

```python
multiagent = {
    "type": "multiagent_20261001",
    "workflows": {"type": "disabled"},
    "subagents": {
        "type": "enabled",
        "predefined_agents": roster,
        "inline_agents": {"type": "disabled"},
    },
    "advisor": {"type": "enabled", "model": advisor_model},
}
```

Pass it as `multiagent=multiagent` to `client.beta.agents.create`.

**Why `workflows` is written out.** On create, each omitted member takes its default: `workflows` enabled, `subagents` enabled, `advisor` disabled. Skipping the line would leave workflows on.

**Why `inline_agents` is disabled.** Its default, `{"type": "enabled"}`, also lets the agent delegate to agents it defines itself. Disabling it keeps delegation to the roster, and an empty roster then makes the request a 400.

**Why the advisor has its own member.** An advisor is a model the agent consults mid-turn, and adding one is a separate, optional choice. It is off unless you enable it. On `multiagent_20261001` it is configured only through `advisor`, never as a `{"type": "advisor"}` entry inside `subagents.predefined_agents`.

Amazon Bedrock supports only the `coordinator` type and offers no advisor models, so this block doesn't apply there.